A property management portal turns tenant messages into maintenance tickets. The old code compelled the model to call `create_ticket` each time, and Claude Sonnet 5.6 rejects that with a 400 error because it doesn't support a `tool_choice` of type `any` or `tool`. The developer still wants well-formed tickets.

The replacement on the Claude API combines automatic tool choice with strict tool use, which holds tool calls to the tool's schema:

1. Send `tool_choice: {"type": "auto"}`.
2. Explain in the prompt when `create_ticket` should be called.
3. Mark the tool `strict: true`, and put `additionalProperties: false` on every object in its schema, nested ones included.

Strict tool use supports only a subset of JSON Schema, so the ticket schema needs a review. Under `auto`, Claude Sonnet 5.6 can reply without calling the tool, and the portal needs a code path for that outcome.